**Briefing on past decisions with Claude Cowork beyond legal work**

Many roles field fast questions about something decided earlier. Support and escalations staff ask what a customer was told last time and what has changed. Compliance and risk teams ask which assessments a change reopens. Finance asks whether a new request holds to the assumptions approved in the last forecast. Engineering on-call asks whether a new alert fits a failure mode already decided on. The briefing setup in Claude Cowork isn't specific to legal work and can serve all of these roles.

The pattern has four parts. First comes a skill that knows where decisions are recorded and how the user reads them, obtained either by tailoring one from a plugin or by describing one to Claude. Second, the skill is scheduled so the day is sorted before it starts. Third, the user runs a brief on each question and verifies the source line before signing. Fourth, a connector, which links Claude to a messaging or project-management tool, puts the decision where the team can find it.

The Legal plugin's `/brief` skill shows the pattern in concrete form. After adding the plugin, the user connects an inbox, a calendar, a task tracker, chat, and the store of reviews and decisions, and the skill reads across all of them. One skill then covers both the scheduled and the on-demand work: its daily mode condenses the morning into a short memo, and its topic mode answers a single question when asked.